**Building on AWS, Google Cloud or Microsoft and wanting the October 2026 Haiku model**

Teams on AWS had two routes from October 7, 2026: Claude Platform on AWS and Claude in Amazon Bedrock. Google Cloud teams could go through Claude Models on Google Cloud (Google managed), and Microsoft customers could use Claude in Microsoft Foundry. Anyone working directly with Anthropic had the Claude API. All five channels carried the model that launched that day for high-volume and latency-sensitive work, Claude Haiku 5.5, whose model ID is `claude-haiku-5-5`.